Which argument goes where? A freelancer maintaining a veterinary clinic's booking site has to reword a Claude agent's instructions from a PHP setup script. She has the agent object in hand and is unsure how to lay out the call.

In the PHP SDK for Claude Managed Agents, the method is `$client->beta->agents->update()`, in the `beta` namespace. Its arguments come in three parts. The agent ID goes first, as a positional argument with no name. Next is the named argument `version:`, which carries the agent's version. After that come named arguments for the fields being changed, such as `system:` for the system prompt.

```php
$updatedAgent = $client->beta->agents->update(
    $agent->id,
    version: $agent->version,
    system: 'You maintain the clinic booking code. Keep changes small.',
);
```

Because agents are immutable per version, an update that changes the agent yields a new version.